Flashcard answers in a chemistry study app are generated in bulk and then checked against an answer key. The developer worries that the smallest Claude model will be too weak and has budgeted for a larger one.

Anthropic's measurements show how little accuracy Claude Haiku 5.5 gives up for its price. On GPQA Diamond at `medium`, its default effort, Haiku 5.5 reached 85% accuracy, while Claude Opus 5.5 and Claude Sonnet 5.5 each reached 91%. Per correct answer, Haiku 5.5 cost about a twentieth of what Opus 5.5 cost and about a tenth of what Sonnet 5.5 cost. On a 79-task Claude Managed Agents task set, also at `medium`, it passed 93% of attempts in a single run, for about $0.011 USD per passed attempt.

The volume is high and the key catches wrong cards, so Haiku 5.5 is the model to try first.